**Q: Halfway through a session I need to give the model a new rule and shrink the context. How do I do that on Claude Fable 5.2 without wrecking anything?**

Add to the history and never rewrite it. On Claude Fable 5.2, each `thinking` block is valid only against the `system` prompt, `tools` and messages that preceded it, so editing earlier turns invalidates it and a request that sends it back gets a 400 error by default. Claude Mythos 5.2 follows the same rule.

If your code builds the `messages` array:

- Freeze `system` and `tools` at session start.
- Send the new rule as a mid-conversation `role: "system"` message, on platforms that support those messages.
- Trim context on the server, with compaction or context editing.